**Terminals, run dialogs and launchers on a Claude-operated desktop**

Terminals, run dialogs and launchers should be absent from a desktop driven through the beta computer toolset (Claude Python and TypeScript SDKs) unless the task calls for one. While such a window has keyboard focus, `type`, `key` and `hold_key` execute whatever Claude enters, and a click can launch a program. If you must keep one, do two things: get a person's approval before keyboard input and before clicks, and isolate the desktop so commands reach only as far as the task requires.